`anthropic-managed-claude.cloudpartnerservices.goog` is the Marketplace service of Claude Models on Google Cloud (Anthropic managed), and `gcloud services enable` sometimes can't find it during account setup:

```bash
gcloud services enable claude.googleapis.com \
  anthropic-managed-claude.cloudpartnerservices.goog \
  --project=my-project-id
```

Two fixes apply. Run the command as the account that completed the Google Cloud Marketplace purchase, or contact your Anthropic account representative. In the command, `my-project-id` stands for your project ID.